**Q: How do I get Claude Academy enrollments sorted oldest first, or by most recent change?**

Two query parameters on the Claude API's beta List Academy Enrollments endpoint control sorting. `order_by` picks the timestamp field: `created_at`, the default, or `updated_at`. `order` picks the direction: `desc`, the default, puts the newest first, and `asc` reverses it. When enrollments share a timestamp, they are sorted by `id`.

For oldest first, pass `order=asc`. For the most recently changed first, pass `order_by=updated_at` and keep the default direction:

```bash
curl -G https://api.anthropic.com/v1/organizations/academy/enrollments \
    -H 'anthropic-version: 2026-10-21' \
    -H "Authorization: Bearer $ANTHROPIC_API_KEY" \
    -d order_by=updated_at
```

Only Claude Enterprise organizations without HIPAA readiness enabled can call it, using an Admin API key with `read:academy`.